Maintainers who would prefer not to publish a Model Context Protocol (MCP) server to the MCP Registry manually can automate the job. Done by hand, it involves preparing the `server.json` metadata file, logging in with `mcp-publisher login github` or another authentication method, and finishing with `mcp-publisher publish`. The route to automating publication is GitHub Actions. Keep in mind that the Registry is in preview, and data resets or breaking changes can arrive ahead of general availability.